When a household's electricity reading looks odd, a utility's Claude API agent calls one tool for twelve months of usage and another for local weather, then writes an explanation. The job runs on a schedule, so the developer tries queuing it for the 50% batch discount and discovers that the back-and-forth with tools has nowhere to happen.

Batch processing requests are single-shot: no tool loop can run partway through. The workaround that sometimes applies is flattening. The utility's own code pre-fetches the usage history and the weather for each account, places both in the prompt, and submits one self-contained request per account in the batch.

This is an architecture decision, not a parameter, because it changes how the model reasons. The developer should compare the flattened version with the interactive agent on an evaluation before switching, and should expect results asynchronously within 24 hours.